A new hire on a garden-design chatbot inherits saved Claude Haiku 5.5 conversations and a ticket: find out whether the bot loses its reasoning mid-chat. She starts writing a replay loop by hand.

A probe script for preserved thinking already does this. Preserved thinking binds each `thinking` block to the conversation before it, so rewriting history drops later blocks or fails the request. The script takes a directory with one captured conversation per file:

```text
python3 shared/preserved-thinking-migration/drop_block_probe.py captures/ --dry-run
python3 shared/preserved-thinking-migration/drop_block_probe.py captures/ --yes --count-tokens --mode error
python3 shared/preserved-thinking-migration/drop_block_probe.py captures/ --yes --json probe.json
python3 shared/preserved-thinking-migration/drop_block_probe.py captures/ --yes --mode error
```

The first line validates the capture, prints the plan and sends nothing. The second is a free pass on the token-counting endpoint, where 400s mark the breaks. The third is the `drop_block` replay. The fourth sets `prefix_mismatch_behavior` to `"error"` for anyone who wants the 400 text. The last two send billed requests.